Sanjay's chat notification is meant to say "Anna's request was approved by Marco," but he doesn't know where the names sit in the data his school district's admin tool receives.

In the response from the Claude API's Approve Spend Limit Increase Request endpoint, `actor` is who submitted the request and `resolved_by` is who approved or denied it. A user in either place looks like this:

```json
{
  "deleted": true,
  "email_address": "email_address",
  "name": "name",
  "type": "user_actor",
  "user_id": "user_01WxYzAbCdEfGhJkMnPqRsTu"
}
```

The object has `"type": "user_actor"`, a `user_id` beginning with `user_`, plus `name`, `email_address` and `deleted`. Sanjay needs a fallback, because `name` and `email_address` are null when the account is unavailable or deleted; `deleted` is true only for deleted accounts. He also checks `type` first, since `resolved_by` can instead be a scoped Admin API key or `null`.